To store a replacement credential for a Helm-installed MCP tunnel in Claude Enterprise when you manage its Secret by hand, create a second Secret instead of reusing the first. `read -rs TOKEN` takes the value without echoing it, and `printf` pipes it to `kubectl`:

```bash
read -rs TOKEN
printf %s "$TOKEN" |
  kubectl -n mcp-tunnel create secret generic "tunnel-connect-$(date +%Y%m%d%H%M)" \
    --from-file=connect-token=/dev/stdin
```

The Secret gets a timestamped name starting with `tunnel-connect-`, which `kubectl` prints, and the connect token sits under the key `connect-token`. The example assumes the install name `mcp-tunnel`.